**Q: I keep my app's data in a Cloud SQL for PostgreSQL database. Is there a Claude plugin for that, or would I only find something for querying a database that's already set up?**

There is one, and it covers more than an existing database. The Claude plugin marketplace lists a plugin named Cloud SQL PostgreSQL, which carries the "Anthropic verified" label. Its listing describes its purpose this way: "Create, connect, and interact with a Cloud SQL for PostgreSQL database and data." That description names three jobs. The plugin can be used to create a Cloud SQL for PostgreSQL database, to connect to one, and to work with both the database and the data stored in it.